**Request format of the Google managed offering**

On Claude Models on Google Cloud (Google managed), where Google operates Claude as part of Google Cloud's Agent Platform, calls go to Agent Platform prediction endpoints. Two values sit in different places than on the Claude API:

- The model is part of the URL, not a `model` field in the request body.
- The version is the body field `anthropic_version`, not the `anthropic-version` header.